After a weekend hackathon, a student volunteer is asked to clean up what his team created for a trip-planning demo. He types the command he remembers from an older copy, `npm run teardown`, and it isn't there.

His team used the road trip planner, an example for Claude Managed Agents, Anthropic's hosted agent runtime, in the version that lives in anthropics/claude-quickstarts. When the example moved there from anthropics/claude-cookbooks, both `npm run setup` and `npm run teardown` were dropped. Teardown is now a shell script:

```
./agents/teardown.sh
```

It is the counterpart of `./agents/setup.sh`, which, together with the `ant` CLI, creates the two agents, the environment and the vault defined in YAML under `agents/`. The volunteer should run `./agents/teardown.sh` in place of the npm command.